**Other signs of an outside program in Claude apps gateway audit events**

*I checked `user_agent` for a developer and it looks like Claude Code on every request. Since anyone can copy that string, is there anything else worth looking at?*

Two more fields in the same `inference` audit events can give another program away.

* `client_ip`: scan for an address that doesn't match where this developer normally connects from.
* `request_id_from_client`: scan for `true`. For traffic from Claude Code and Claude Desktop, the Claude apps gateway is the one that generates the request ID, so `true` hints at a different program.

Both fields can point to outside use of the developer's gateway token, but they are indicators only. The gateway can't verify which program is signing in.